**Validating input locally before the Python registration call**

Several constraints on an Amazon S3 bucket registration can be tested before any request leaves the machine. The script below registers a bucket for customer-owned storage, the Enterprise Frontier Safeguards (EFS, beta) feature that holds Sealed Safety Data in your cloud account, using the Anthropic Python SDK and the Admin API.

```python
import re
import anthropic

config = {
    "type": "aws",
    "account_id": "111122223333",
    "bucket_name": "acme-claude-retention",
    "region": "us-east-1",
}

assert re.fullmatch(r"[0-9]{12}", config["account_id"])
assert re.fullmatch(r"[a-z0-9][a-z0-9-]{1,61}[a-z0-9]", config["bucket_name"])

client = anthropic.Anthropic()

storage = client.beta.organization.external_storage.create(
    display_name="Claude retention",
    provider_config=config,
)

print(f"id: {storage.id}")
print(f"status: {storage.status.type}")
```

The first assertion reflects that `account_id` is the 12-digit ID of the AWS account owning the bucket. The second encodes the `bucket_name` format: 3 to 63 characters drawn from lowercase letters, digits and hyphens, with a letter or digit at each end. A dot or a capital letter fails the pattern. The `type` is fixed at `aws` for S3.

Some rules are beyond a regular expression. The name has to be globally unique, and if the setup file will create the bucket, it can't be the name of one you already own. The `region` has to be among those Anthropic supports and has to match the bucket's location, since a mismatch makes activation of the bucket fail.

No credential appears in the code. Set `ANTHROPIC_AUTH_TOKEN` to an access token that has the `org:admin` scope and belongs to an account with the admin role, and leave `ANTHROPIC_API_KEY` unset. Should the call return a 401 error, get a new token, as this kind is short-lived.